**Sending Claude a picture of the viewport versus sending text**

To show Claude what the browser viewport looks like, return a list holding an image block: `type` is `"image"`, and `source` has `type` `"base64"`, `media_type` `"image/png"`, and the encoded image in `data`. That is how the browser use tool's `screenshot` call is answered on the Claude API. Reporting a navigation, page read, click, or typed text takes only text, which suits `navigate`, `read_page`, `left_click`, and `type`. Both forms go in the `content` field of the `tool_result`, which allows a plain string or a block list.